Wallet, transaction, token and contract results from blockchain lookups in Claude can be shown as a visual card, which the marketplace listing calls "a clean visual card." An interactive dashboard produces this view, and using it is optional rather than required. The dashboard is a feature of the Etherscan connector, Claude's read-only link to more than 60 EVM chains.